A developer who wants to learn from a coding session, and not only finish the task, can give Claude standing instructions to that end. One such set encourages Claude to offer educational insights about implementation choices, to explain the patterns and decisions in a codebase, and to balance completing the task with opportunities to learn. These are the instructions that Anthropic's Explanatory Output Style plugin for Claude Code adds by itself at each session's start, provided the plugin is enabled.